From 250 to 1,536 characters: that is the increase Claude Code 2.1.105 made to the listing cap on skill descriptions. Descriptions can still end up truncated, and for that case the version introduced a warning shown at startup. Both changes were grouped in the changelog as improved skill description handling.